**My agent keeps working on the repo's default branch, but the code I care about is on `release`. Where do I tell a Claude Managed Agents session which branch to use?**

Set `checkout` on the GitHub repository resource when you create the session. A resource without `checkout` gets the repository's default branch, which explains what you see.

```json
{
  "resources": [
    {
      "type": "github_repository",
      "url": "https://github.com/owner/repo",
      "authorization_token": "ghp_...",
      "checkout": { "type": "branch", "name": "release" }
    }
  ]
}
```

`checkout` has a second shape for a fixed point in history: `{"type": "commit", "sha": "..."}`. The key differs between the two, with `name` for a branch and `sha` for a commit. Both belong to the beta Managed Agents API, enabled by the `managed-agents-2026-04-01` header.